**`allowed_domains` is chosen differently for each web tool**

`allowed_domains` (Java and PHP: `allowedDomains`; C# and Go: `AllowedDomains`) is set separately on `web_search` and on `web_fetch`, the two web tools in Claude Managed Agents (beta). An allowlist is recommended on both, but the selection rule differs. For `web_search`, the entries are the sites you want results from. For `web_fetch`, the entries are only the sites the agent needs.